The Claude Console sign-up flow shows an option to join an organization when the person's business email address matches a discoverable organization, meaning one where an Admin has enabled organization discovery for that domain. Joining is optional: the person can choose to join or to continue with a personal account. If they ask to join, the organization's approval mode decides whether they are added immediately or wait for an admin. Organizations with single sign-on (SSO) enabled can't be discovered this way.